**We promoted a new version of one of our Agent Skills and it's now failing evaluations in production. Do we patch it live or what?**

Revert immediately to the last known-good version. That is the recommended rollback plan for Agent Skills deployed through the Claude API when a new version fails evaluations in production.

The plan depends on preparation: maintain the previous version as a fallback whenever you promote a new one. Production should be pinned to specific versions, and omitting `version` would keep requests on the latest upload, which is the failing one. Any fix you write afterward counts as a new deployment, so it needs the full evaluation suite and a full security review before promotion.